# Code Review: Thread Timing Script for Claude Platform on AWS

**Purpose of the change:** read the timing of one Managed Agents thread (an execution thread within a session) through the beta Get Session Thread endpoint on Claude Platform on AWS.

Submitted version:

```bash
curl https://aws-external-anthropic.$AWS_REGION.api.aws/v1/sessions/$SESSION_ID/threads \
    -H 'anthropic-version: 2026-10-21' \
    -H 'anthropic-beta: managed-agents-2026-04-01' \
    -H "Authorization: Bearer $ANTHROPIC_API_KEY"
```

**Comment 1: the path is incomplete.** Get Session Thread takes a pair of string path parameters, `session_id` and `thread_id`. Only the first is here, so append `/$THREAD_ID`.

**Comment 2: the authentication belongs to another platform.** The AWS form of this call is signed by curl with `--aws-sigv4` and `--user`, and it passes the session token in `x-amz-security-token`. Please drop the bearer header.

**Comment 3: add the workspace header.** The endpoint marks `anthropic-version` (string), `anthropic-beta` (array of `AnthropicBeta`) and `anthropic-workspace-id` (string) as optional headers. The AWS example sends all three, and this script should follow it.

Revised version:

```bash
curl https://aws-external-anthropic.$AWS_REGION.api.aws/v1/sessions/$SESSION_ID/threads/$THREAD_ID \
    -H 'anthropic-version: 2026-10-21' \
    -H 'anthropic-beta: managed-agents-2026-04-01' \
    --aws-sigv4 "aws:amz:$AWS_REGION:aws-external-anthropic" \
    --user "$AWS_ACCESS_KEY_ID:$AWS_SECRET_ACCESS_KEY" \
    -H "x-amz-security-token: $AWS_SESSION_TOKEN" \
    -H "anthropic-workspace-id: $ANTHROPIC_AWS_WORKSPACE_ID"
```

**Comment 4: read timing from `stats`.** For the follow-up step that extracts the numbers, the example response reports the thread's timing in this nested object:

```json
"stats": {
  "active_seconds": 0,
  "duration_seconds": 0,
  "startup_seconds": 0
}
```

The three values are one level down, inside `stats`, and not at the top of the response.